The earnings-analysis skill in Anthropic's financial-services repository compares the size of an earnings update (a report on one quarter's results) with that of an initiation report (which covers the complete company):

| Aspect | Earnings update | Initiation report |
|---|---|---|
| Length | 8-12 pages | 30-50 pages |
| Words | 3,000-5,000 | 10,000-15,000 |
| Tables | 1-3 summary | 12-20 comprehensive |
| Figures | 8-12 | 25-35 |